**I manage my own savings and I'm not licensed in anything. Is Claude for Financial Advisors meant for individual investors like me as well?**

No. The plugin's disclosure is headed "For Financial Professional Use Only," and it says the plugin is intended only for firms and financial professionals that are appropriately licensed, registered, authorized or approved. Anthropic describes it there as an AI-powered technology service that assists financial professionals. The listed uses are research, analysis, information retrieval, issue identification, and the preparation of drafts, summaries, presentations and other work product.